**I prepaid a full year of Claude Team, and we're switching to the research discount midway through. When should I expect the refund on my card?**

No refund will arrive. If you apply the Claude Team plan for scientists discount partway through a prepaid annual Team term, the unused portion of that term is converted into a credit on your workspace's billing account. It's an account credit, so nothing goes back to the original payment method. Your plan moves to monthly billing at the discounted rate, and the credit is put toward future monthly invoices automatically. If every seat is a Standard seat at $0 per user per month, the credit sits on the account until a charge is generated.